Holiday season is coming, and Kwame, who sells hot sauce through a Subbly store, wants to add a gift card, a sampler box with contents he picks himself, and a second box where shoppers choose their own bottles. He also needs to raise one monthly price.

All of these are catalog changes, and the Subbly Ecommerce Toolkit plugin for Claude has a component for them called `subbly-catalog`. It creates and changes what a Subbly store sells: one-time products, gift cards, subscription products, variants, plans and prices. It also covers bundles of two kinds, fixed and build-your-own, with subscription boxes and kits given as examples. Kwame's sampler is a fixed bundle, the choose-your-bottles box is a build-your-own bundle, and his gift card and price change are also on the component's list.